**Where a new tool result goes in the history**

A podcast-editing assistant starts long audio exports and reports back when they finish. Its developer appends a fresh `user` message for every batch of tool output, and sometimes two such messages sit back to back, both mentioning the same call.

Async tools on the Claude Messages API suit slow exports on models that support them: a call first gets a `tool_result` with `"status": "running"`, and its final "late result" follows afterward. The placement of new results depends on the last message:

- If a response from Claude follows the last results, add a new `user` message.
- If no response follows them, put the new results in that same `user` message. There, a newer result of a call replaces the older one, matched by `tool_use_id`.

An export's final result therefore overwrites its running result when no response came between them.